`/math-proof:siege`, a skill in the math-proof plugin for Claude Code, has seven numeric settings with these defaults:

```
ESC_ROUND = 4
WAVE = 4
WAVE_DEEP = 10
MAX_ROUNDS = 14
MIN_ROUNDS = 4
REFINE_STEPS = 2
MAX_COMMIT = 9
```

Each one applies unless the invoking message overrides it by name, using a NAME=value token placed before the problem. Values supplied that way are used as given.